A contractor is building an admin page for a law office that uses Zoom. The office manager wants to open an attorney's profile, see that person's TSP accounts, add a new one, and edit or remove an old one.

The Zoom Meetings API covers this with five per-user operations in its TSP tag, according to the Meetings reference in the Zoom plugin for Claude:

```
GET    /users/{userId}/tsp          userTSPs
POST   /users/{userId}/tsp          userTSPCreate
GET    /users/{userId}/tsp/{tspId}  userTSP
PATCH  /users/{userId}/tsp/{tspId}  userTSPUpdate
DELETE /users/{userId}/tsp/{tspId}  userTSPDelete
```

On the shorter path, GET lists the user's TSP accounts and POST adds one. With `{tspId}` appended, GET, PATCH and DELETE get, update and delete a single account. The operation IDs `userTSPs` (list) and `userTSP` (one account) differ only by a final letter. Requests go to `https://api.zoom.us/v2`.